Claude Mythos 5 is the most expensive of five compared Claude models that all have a 1M-token context window and 128K max output. Base prices per million tokens, input / output:

- Claude Mythos 5 (verification required): $10 / $50
- Claude Fable 5.2: $8 / $40
- Claude Opus 5.6: $4 / $20
- Claude Sonnet 5.6: $2 / $10
- Claude Haiku 5.5: from $0.10 / $0.50